**On Claude Enterprise `usage_report` I pull a week of per-minute data and never set an end date. Does that work unchanged on `/analytics/usage`?**

No, both habits need to change. The legacy `usage_report` and `cost_report` endpoints let you omit `ending_at` alongside `bucket_width`, and they let `1m` (per-minute) buckets cover as many as 31 days.

The beta Usage and Cost Analytics API is stricter on each point. Any request that sets `time_bucket_width` must also include `ending_at`, and a request for `1m` buckets can span 24 hours at most. For your week of per-minute data, send seven requests, each covering one day with its own `starting_at` and `ending_at`. The same rules apply to `/v1/organizations/analytics/cost`.